**Do our users need the AWS CLI installed to sign in to AWS for Bedrock from Claude Desktop?**

Not for in-app sign-in. In Claude Desktop on 3P, the string key `inferenceBedrockSsoStartUrl` ("AWS SSO start URL", since version 1.6259.0) enables AWS sign-in inside the app with no AWS CLI. Set it together with three other keys:

- `inferenceBedrockSsoRegion`: the IAM Identity Center home region.
- `inferenceBedrockSsoAccountId`: the 12-digit AWS account ID assigned to users in IAM Identity Center.
- `inferenceBedrockSsoRoleName`: the IAM Identity Center permission set that lets users run Claude in that account.

All four are consent-required, so by default values from a bootstrap server need user approval unless machine-scoped device management set that server's address.